An aquarium hobby app asks Claude Sonnet 5.6 for tank volumes and shows the answer in a small numeric field. Each question ends with "Number only", and the app then adds a separate operator note about units. Some volumes come back wrong.

That note is a mid-conversation system message, a `role: "system"` entry in the Claude API's `messages[]`. Claude Sonnet 5.6 supports them on platforms that offer the feature, with one hazard: placed right after a question that asks only for a calculation's result, the message can make the model skip thinking and get the answer wrong.

The fix drops the system entry for these requests and moves its text into the user message, ahead of the question:

```json
{"role": "user", "content": [
  {"type": "text", "text": "Report volumes in litres."},
  {"type": "text", "text": "The tank is 90 by 45 by 50 cm. What is its volume? Number only."}
]}
```